**Error: "Failed to spawn Claude Code process: spawn node ENOENT"**

This message can appear when a TypeScript program that uses the Claude Agent SDK tries to start the Claude Code CLI as a subprocess and the launch fails. The Hello World example for the SDK resolves it by naming the Node.js binary explicitly in the configuration passed to `query()`:

```typescript
const q = query({
  prompt: 'Your prompt here',
  options: { executable: "node" }
});
```

The option to set is `executable`, and the value that addresses this error is `node`.